**Can I call my mod `claude-tally`? Anything to check before I share it?**

*Just finished my first Claude Code mod and the `claude-` prefix seemed like a nice touch.*

Pick a different name. Some plugin names are reserved for Anthropic's own plugins, and a name that starts with `claude-` is one example. If the `name` in your mod's manifest is reserved, validation fails. That validation is the check to run before you share any mod: point `claude plugin validate` at the mod's directory from your shell.

```bash
claude plugin validate ./first-mod
```

The command checks the manifest and runs static analysis on the hooks module's source, without executing your code or starting a session. A successful run prints `✔ Validation passed`.